A `compaction` entry in `usage.iterations` of the Claude beta Messages API is not a basis for working out the context window size. The warning holds even when the `compaction` entry is the last one in the breakdown. Its counts describe the server-side request that summarizes the context being closed, and they can be much smaller than that context. The context window size is calculated from the last `message` entry, which records a model sampling iteration.